**Q: For a single package inside our monorepo, I suppose claude-md-improver has me reuse the project-root CLAUDE.md template?**

No, it has a dedicated template for that. The claude-md-improver skill, in the claude-md-management plugin of Anthropic's claude-plugins-official repository, provides a Package/Module template for packages within a monorepo or distinct modules. It starts with the package name and purpose, followed by four sections: Usage, which holds an import or usage example; Key Exports; Dependencies, with the reason each one is needed; and Notes.

````markdown
# <Package Name>

<Purpose of this package>

## Usage

```
<import/usage example>
```

## Key Exports

- `<export>` - <purpose>

## Dependencies

- `<dependency>` - <why needed>

## Notes

- <important note>
````